The **Test setup** check whose message starts "Another organization's External Storage" looks for conflicts around an Enterprise Frontier Safeguards (beta) bucket on Amazon S3. An External Storage is Anthropic's record of a bucket, as opposed to the bucket itself. The check fails if a different Anthropic organization has used part of this setup, or if another AWS account has the bucket name in use. Storage destinations belonging to a deleted organization can be counted as well.